The `/feedback` command in Claude Code sends Anthropic a copy of your conversation history, including code. The `/bug` and `/share` commands submit through the same path. To opt out, set an environment variable:

```bash
export DISABLE_FEEDBACK_COMMAND=1
```

With a third-party provider such as Amazon Bedrock or Google Cloud's Agent Platform, or with no Anthropic credentials configured, `/feedback` writes a local archive instead of sending the report.